**`ChatOptions` properties skipped by `AsIChatClient()` adapters**

`ChatOptions` still has `Temperature`, `TopK`, and `TopP` available to set, but the Anthropic C# SDK pays them no attention in its chat adapters as of v13, the version that uses Claude API version `2026-10-21`. The adapters in question are the `IChatClient` objects obtained from `AsIChatClient()`. All three sampling options are ignored there.